Anthropic's pitch-deck skill, found in the Pitch Agent plugin of the financial-services GitHub repository, offers a recognition test for fake tables on PowerPoint slides. Anyone typing `|` characters, or relying on spaces or tabs to create columns, is producing text and not a table. The skill also sets a mandatory check: once Claude has created any table, it must verify that the result is an actual table object. The verification methods are kept in the skill's reference file `xml-reference.md`, which holds PowerPoint XML patterns for tables, shapes and arrows.